Claude Mythos 5.2 can use async tools on the Claude API, Claude Models on Google Cloud (Anthropic managed and Google managed), Microsoft Foundry (hosted on Anthropic), and Amazon Bedrock (bedrock-runtime). With this Messages API feature, the application declares the wait tool and reports a slow call as running, then sends the result when it's ready. On bedrock-runtime the route is InvokeModel only, not Converse, and AWS GovCloud is excluded. Amazon Bedrock, Claude Platform on AWS, and Microsoft Foundry (hosted on Azure) don't list the model for async tools.